**Briefing for plant managers: how the daily-production-report skill points to the right people**

Anthropic's Claude for Manufacturing plugin includes a daily-production-report skill whose OEE rules keep the cause of a bad day visible.

**Three numbers, always.** Claude is instructed to show availability, performance and quality separately and never to give the composite OEE alone. The skill counts this as a done-when condition, not a matter of presentation. Its illustration is a 62% result: caused by availability it is a maintenance problem, and caused by quality it is another meeting with other people in the room. The composite says that the day was bad, and the components say who to call.

**Per asset or per line.** The report computes OEE at one of those two levels and declares which. A figure averaged over a five-machine cell hides the one machine at fault, which is usually the reason for looking. The skill also has Claude use the plant's own term (cell, line or work center), taken from the `## Plant context` block.

**A denominator that the site defines.** Availability equals run time divided by planned production time. That denominator is configured per site and not derived from data: scheduled shift hours, minus the items the plant excludes, for instance planned maintenance windows, breaks or scheduled changeovers.

**Two kinds of non-running time are handled with care.** A scheduled PM (planned maintenance) window is removed from the denominator and is not logged as a stoppage, because scoring it as unavailability would punish the plant for maintaining equipment correctly. A machine that sat idle with nothing to run is common and is not a maintenance problem. Whether such no-demand time is excluded from planned production time is the plant's own definitional choice, recorded at onboarding, and the skill tells Claude to leave that decision alone.